**Where did the Dynamic workflows option in Claude Code's `/config` go? And what does it change when it's there?**

That toggle edits your user settings file, `~/.claude/settings.json`. Flipping it away from your plan's default writes the `enableWorkflows` key there; flipping it back to the default deletes the key again. The default is on, except on the Pro plan.

Claude Code hides the row in two situations: some source other than your user settings sets `enableWorkflows`, or such a source sets `disableWorkflows` to `true`. Look at the project's `.claude/settings.json`, at `.claude/settings.local.json`, and at any managed settings your organization deploys to find which one holds either key.